An outcome rubric in Claude Managed Agents is a markdown document with explicit per-criterion checks, and it is the required `rubric` field of a `user.define_outcome` event. It can be supplied in either of two forms:

```json
{"type":"text","content":"…"}
{"type":"file","file_id":"…"}
```

The first is inline. The second points to a file uploaded once through the Files API, which can be reused across sessions. A grader is provisioned automatically and works in a separate context window, isolated from the agent's choices. Its pass/fail explanation is fed back for the next iteration.